**Since the API doesn't force async tool calls to finish, I just abandon them when a user hits cancel. Any downside?**

You're right that the Claude API never requires an async tool call to end. The downside appears if that conversation is ever sent again. The call's latest result in `messages` still says `running`, so Claude might wait for a result that will never come.

The same applies whenever your application stops work on a conversation mid-call, including a process shutdown. If you can still deliver the call's real outcome later, do that. Otherwise, end the call by writing a `failed` result for it, so Claude knows that the call is over when the conversation resumes.